The last screen of a Claude Desktop on third-party (3P) export lists items that the export left out. If needed items appear there, the user applies the matching fix and exports again:

- On Windows, close other programs, since a file that another program has open can be left out.
- On a version before 6.6395.0, update the old device, because those versions have a 100 MB limit on some files.
- For a listed design or slide deck, choose **Everything** in place of **Last 30 days** or **Last 90 days**.

Items that remain listed call for an administrator to copy the data.